`ServiceAccount` is the object returned by the Claude API's Update Service Account endpoint, `POST /v1/organizations/service_accounts/{service_account_id}`. It describes a named non-human identity within the caller's organization. The example 200 response has identity fields (`id`, `type`, `name`), the two mutable fields (`description`, `organization_role`), and timestamp and actor ID pairs for creation, update and archiving:

```json
{
  "id": "svac_01SDCCSbTxrXDpWc1phhtcfK",
  "archived_at": "2019-12-27T18:11:19.117Z",
  "archived_by_actor_id": "archived_by_actor_id",
  "created_at": "2024-10-30T23:58:27.427722Z",
  "created_by_actor_id": "created_by_actor_id",
  "description": "description",
  "name": "ci-deploy-bot",
  "organization_role": "admin",
  "type": "service_account",
  "updated_at": "2024-10-30T23:58:27.427722Z",
  "updated_by_actor_id": "updated_by_actor_id"
}
```